On a ticket titled "build URL and version logic for Google", a developer at a crossword-puzzle app has budgeted two days. He has read that requests through Google put the model name in the address and the version in the body, and assumes his Python code must do both.

The ticket can be closed. Those two differences on Claude Models on Google Cloud (Google managed) matter when writing cURL requests by hand; the Anthropic SDK handles both. He passes `model` as usual to an `AnthropicVertex` client:

```python
from anthropic import AnthropicVertex

client = AnthropicVertex(project_id="MY_PROJECT_ID", region="global")
message = client.messages.create(
    model="claude-sonnet-5-6",
    max_tokens=1024,
    messages=[{"role": "user", "content": "Write a clue for ORBIT."}],
)
```

The SDK moves `claude-sonnet-5-6` into the Agent Platform endpoint URL. It also sets `anthropic_version`, choosing the API version that it uses with the Claude API.